A flat table of cell counts identifies each sample with `sample_id` and reports `viable_cell_density` with `viable_cell_density_unit`, then `total_cell_count` and `viability_percent`. Cell size follows as `average_cell_diameter` and `average_cell_diameter_unit`. The row closes with `analyst`, `measurement_datetime` and `instrument_serial_number`. These ten headers, in that order, are the standard cell counting columns that the flattening guide of the instrument-data-to-allotrope skill lists for ASM JSON converted to CSV. The skill is part of the Bio-Research plugin in Anthropic's knowledge-work-plugins repository.